A developer at a translation bureau wants a two-week grid of Claude usage. One axis is the `team` label on projects, and the other is the `cost_code` label on individual conversations. Each label works alone for 14 days, yet the pair returns `400`.

```
group_by[]=tags.claude_apps[cost_code]&group_by[]=tags.claude_project[team]
```

The usage and cost analytics API (beta, header `analytics-usage-cost-2026-08-24`) is stricter about this pair. When `tags.claude_apps[<key>]`, a chat and session tag, is grouped with any other tag, project tags included, the limits for grouping with another dimension apply. The longest range becomes 3 days, and `time_bucket_width` must be `1d` or not set. The grid needs five requests, each covering 3 days or fewer.

Both kinds of tag count toward the limit of five tags, so this request uses two. Neither kind counts toward the separate limit of five dimensions in `group_by`.